A new commercial counsel disagrees with how a recent confidentiality agreement was rated and wants to find where the rating rules actually live so she can review them.

For the nda-review skill in Anthropic's `commercial-legal` plugin, the rules are in the team's own config file:

```
~/.claude/plugins/config/claude-for-legal/commercial-legal/CLAUDE.md
```

Inside it, the path is `## Playbook`, then the matching side (sales-side or purchasing-side), then `NDA triage positions`. The skill calls that section the source of truth for what makes a non-disclosure agreement GREEN, YELLOW or RED for this team on this side, and it tells Claude to read it before triaging anything. The three bucket definitions stay stable, while the criteria that fill each bucket come from this section.